Dmitri edits a travel site and is uneasy about letting an AI assistant near live pages. A loosely worded request to "clean up old articles" might, he fears, take something offline or erase it.

The Agility CMS MCP server, the Claude marketplace connector that gives assistants access to Agility CMS, gates destructive actions, according to its listing. Publish and unpublish ask for explicit confirmation, and a delete requires typing DELETE.

One protection depends on the client. On clients that support MCP elicitation, those prompts render in the user's own UI, so the AI assistant can't satisfy them on its own. The listing makes that claim only for such clients. With one of them, Dmitri would see the prompt in his own interface and type DELETE himself before an article is removed.